**Controlling how a published page is labeled**

The name people see in a shared link, and the name listed in your gallery on claude.ai, is the title of the page that Claude Code published. Unless you say otherwise, Claude selects it, together with a browser-tab icon suited to the content, such as a calendar or a chart. Telling Claude the wording or icon you prefer is enough to set either one. Both are properties of a Claude Code artifact, the live web page created from a session.